A backend engineer at a property management firm has already encoded a quarterly occupancy report as a base64 string. So far he has only sent Claude plain sentences, and he can't tell where the file belongs in the request.

With PDF support in Claude's Messages API, the `content` of a user message is a list of content blocks, each with its own `type`. The PDF goes in a `document` block, followed by a `text` block that holds the question. The document block's `source` carries three fields: `type` set to `base64`, `media_type` set to `application/pdf`, and `data` holding the encoded file. With the Python SDK:

```python
from anthropic import Anthropic

client = Anthropic()
content = [
    {
        "type": "document",
        "source": {"type": "base64", "media_type": "application/pdf", "data": base64_string},
    },
    {"type": "text", "text": "What's in this document? Answer in a single sentence."},
]
response = client.messages.create(
    model="claude-sonnet-5-5",
    max_tokens=8192,
    messages=[{"role": "user", "content": content}],
)
```